The tool search tool on Claude Platform requires that at least one tool in the request stay non-deferred, meaning that its definition does not set `defer_loading: true`. Normally that tool is the tool search tool itself. On Claude 4.5 and later models, Claude's context initially contains only the tool search tool and any other non-deferred tools, while deferred tools load when Claude discovers them through a search.